**I was told a system entry in Claude's `messages` can only ever come after a user turn. Are there really no exceptions?**

One exception exists. On the Claude API, a mid-conversation system message (a `{"role": "system", ...}` entry carrying an operator instruction) may also come after an `assistant` message, provided that the assistant message ends in server-tool use. Any other assistant message, such as one that finishes with plain text, doesn't qualify, and then the system entry needs a user message directly before it. The rule for the other side stays the same in both cases: the entry is last in `messages`, or an `assistant` turn follows it. All of this applies only to models that support mid-conversation system messages.